**Q: It's safety data, so I figured the EFS bucket gets S3 Object Lock. Is that what the template turns on?**

It doesn't. The setup file for customer-owned storage in Enterprise Frontier Safeguards (EFS, in beta) creates the Amazon S3 bucket with S3 Object Lock off. The other bucket settings are these:

* Versioning is on.
* Default encryption uses the bucket's KMS key, named by its key ARN, with S3 Bucket Key on.
* Public access is blocked.
* ACLs are off (`BucketOwnerEnforced`).

The file also adds a bucket policy that denies permanent deletes of object versions under `slab/`. If you create the bucket another way than through CloudFormation or Terraform, it needs to match the file.